**Q: I've been a compliance officer for years, so be specific. What does the compliance skill in Claude for Financial Advisors cover?**

A: In the Claude for Financial Advisors plugin, the skill is named Compliance and AI policy. It highlights content that may warrant additional compliance review, based on criteria that the user configures, and it screens client-facing language against the SEC Marketing Rule to flag potential issues. On the documentation side, it helps firms record review activities within their existing governance and recordkeeping processes. It also includes a self-guided AI-policy workflow that helps firms document their use of AI under SEC rules. The skill flags and documents, and Anthropic states that compliance determinations remain subject to human review and approval.